**Whose encryption key does Enterprise Frontier Safeguards use? Do I have to bring one?**

Bringing your own key is recommended but not required. Enterprise Frontier Safeguards (EFS), Anthropic's beta Zero Data Retention offering for eligible organizations using Claude's most capable models, encrypts data with either your key or an Anthropic-managed key.

The default option, called Anthropic managed, offers the same two possibilities: an Anthropic-managed key or a key of yours. So a customer-held key isn't exclusive to EFS, and using one doesn't by itself put a workspace on EFS. EFS also requires your own bucket, whereas Anthropic managed keeps the data in Anthropic-managed storage.